**Q: I've finished a draft skill for my Claude Code plugin. What should I check before I call it done?**

The skill-development skill in Anthropic's plugin-dev plugin (GitHub repository anthropics/claude-plugins-official) says that validating a plugin skill differs from validating a generic skill. Its Step 5, "Validate and Test", lists eight checks:

1. The skill directory is in `plugin-name/skills/skill-name/`.
2. SKILL.md, the skill's required main file, has frontmatter with name and description.
3. The description includes specific user queries as trigger phrases.
4. The body uses imperative/infinitive form, not second person.
5. SKILL.md is lean (~1,500-2,000 words), with detailed content in references/.
6. All referenced files exist.
7. Examples are complete and correct.
8. Scripts are executable and work correctly.